Binder Gauntlet's screen, described in Anthropic's life-sciences repository, measures structure-predictor confidence rather than affinity. In its PD-L1 back-test, recognised binders scored 0.64–0.84 on the mean ipSAE interface confidence of two ESMFold2 configurations and Protenix, and the value did not track binding strength. The engineered PD-1, reported to bind thousands of times tighter than natural PD-1, scored 0.84 against 0.83. Avelumab, the one recognised marketed antibody, scored 0.83, and BMS-936559, the antibody that did not go beyond early-phase trials, scored 0.64–0.68.